**`messages` history for an async tool call in the Anthropic Python SDK**

`client.messages.create` receives the whole async exchange in `messages`. The custom call `toolu_01` gets an immediate running result, Claude calls `wait` as `toolu_02` with empty input, and the last `user` message answers `wait` and adds the late result. That late result is final, so it has no `status`. Use the latest SDK version.

```python
import anthropic

client = anthropic.Anthropic()

response = client.messages.create(
    model="claude-opus-5-6",
    max_tokens=1024,
    tools=[
        {
            "name": "run_tests",
            "description": "Run the test suite of one package. A run takes minutes.",
            "input_schema": {
                "type": "object",
                "properties": {"package": {"type": "string"}},
                "required": ["package"],
            },
        },
        {"type": "wait_20261101", "name": "wait"},
    ],
    messages=[
        {"role": "user",
         "content": "Run the tests of the api package and tell me what failed."},
        {"role": "assistant", "content": [
            {"type": "tool_use", "id": "toolu_01", "name": "run_tests",
             "input": {"package": "api"}},
        ]},
        {"role": "user", "content": [
            {"type": "tool_result", "tool_use_id": "toolu_01",
             "content": "Started job 12. The tests are still running.",
             "status": "running"},
        ]},
        {"role": "assistant", "content": [
            {"type": "text", "text": "The tests are running."},
            {"type": "tool_use", "id": "toolu_02", "name": "wait", "input": {}},
        ]},
        {"role": "user", "content": [
            {"type": "tool_result", "tool_use_id": "toolu_02",
             "content": "A result arrived."},
            {"type": "tool_result", "tool_use_id": "toolu_01",
             "content": "227 passed, 1 failed: test_login"},
        ]},
    ],
)
```